Sales for a comedy night are slow, and the promoter, Aisha, wants to offer money off. She also suspects that an old offer from last season is still sitting in her Ticket Tailor box office account and should be removed.

Discounts are one of the areas that the Ticket Tailor plugin for Claude handles, and its marketplace listing names five tools for them:

- `discount_create`
- `discount_update`
- `discount_delete`
- `discount_by_id_get`
- `discounts_get`

Read by their names, the tools follow Aisha's plan in order. `discounts_get` and `discount_by_id_get` are the ones for looking up existing discounts, `discount_delete` is the one for the old offer, and `discount_create` is the one for the new offer. If she later wants to alter the new discount, `discount_update` is the matching tool.